**Q: I've run plenty of these migrations and have a good feel for token usage. Can I just estimate each Claude model/effort cell's cost from experience?**

Priors alone aren't enough. In an eval-driven cost walk, projections decide which model-tier × effort cells get probed: only those projected below the incumbent's cost, the incumbent being the current passing cell. Early projections in one measured program were about 2× optimistic. Estimates that low under-prune the search, because cells that really cost more than the incumbent look eligible and get run. Base each projection on the tier's token prices times a token profile you measured at the same effort level as the candidate.